The monthly newsletter for an independent bookshop is due Friday, and Tom, who usually works the till, has been asked to write it. He worries about sending it to the wrong people, or about a greeting that shows a blank where a customer's first name should be.

The shop uses Brevo, so the `brevo-campaign-drafts` skill fits. It comes with Brevo Skills – Automations.app, a plugin of 12 skills in the Claude marketplace. The listing says the skill drafts a Brevo email campaign or newsletter with audience criteria, a subject, preview text, merge fallbacks and a pre-send review. Audience criteria address who should receive the email. Merge fallbacks, the substitute text used when a personalized field is empty, address the blank greeting. The pre-send review is a check before the newsletter goes out. Tom installs the plugin with "Add to Claude" on its marketplace page.